A recruiting platform shows "You declined the request" whenever linking fails, and a customer writes in, annoyed: he never declined anything. The developer had copied that message from the error text.

With Claude Platform OAuth linked billing (beta, Claude API), an `access_denied` error whose `error_description` reads `the user declined the request` doesn't establish that anyone declined. The same wording appears when the person clicked **Cancel**, when the approval page had no organization to offer, and when the app's own setup blocked linking.

The developer should first check the app: its **Who can link** setting and, if it isn't live, its **Test users** list. If those are fine, the message should say that linking didn't complete, and ask the person to check which Claude account they signed in with and what role they hold in the organization they want to link.